A person whose work sits in Word, Excel, PowerPoint, or Outlook can bring Claude inside those apps, since each one has a Claude add-in. This is the way Claude Cowork, Anthropic's product for delegating multi-step work to Claude, reaches Office documents. The name to look for is Claude for Microsoft 365.